The Carbon Arc MCP Server, a plugin in the Claude marketplace, answers natural language questions with structured data tables. Its listing places this first among four core functions and illustrates it with the example question "Show me Walmart's 2025 credit card spend." A user phrases the request in plain words, and the response comes back as a table of data.